**Some rows from `/v1/organizations/analytics/projects` have no name. Are those all deleted projects?**

Not necessarily. On this Claude Enterprise Analytics API endpoint, which reports the new projects experience, `project_name` is `null` in three cases: the project is private, it was deleted, or it has no name. To spot deletions, look at `project_status`, which every row carries. Its value is `active` or `archived`, and it is `null` when the project has been deleted. So a row where both fields are `null` is a deleted project, while a row with a `null` name and a status of `active` or `archived` is private or unnamed. Make both fields nullable in your schema.